A developer who maintains a logistics firm's shipment dashboard asks Cowork to summarize an attached spreadsheet. The request is blocked. He clicks **Restart from here** and gets the same result, because that action resends the whole message unchanged.

The block is a deny verdict from Inference hooks, a Claude Enterprise feature in which the organization's AI security server approves or rejects governed requests before the model sees them. Each request includes the entire conversation, so continuing means removing the denied content from what Cowork sends.

The right step depends on where that content sits. When the denied message is his latest one, he can edit it, keeping in mind that the edit resends attached files. When the content is in a file, as with this spreadsheet, or in an earlier message, he selects **New task**.